When one Claude Enterprise MCP tunnel stack is already deployed and you plan to keep it, two precautions protect it while you prepare another with Helm. First, start in a different directory, so that the `values.yaml` you create doesn't cost the earlier install its files. Second, pick a name that isn't taken, because the running stack can be replaced by an install that shares its install name.